**Decision guide: which effort level for Claude Fable 5.1?**

Effort is the primary setting for trading intelligence, latency and cost on Claude Fable 5.1. With no evidence yet, run the default, `high`, and let your own evals tell you whether `low`, `medium`, `xhigh` or `max` serves better.

**You were satisfied with Claude Fable 5 and want to spend less.** Try `medium`. At that level Claude Fable 5.1 roughly matches Claude Fable 5 at lower cost. Going down to `medium` or even `low` is reasonable where the evals confirm that quality holds.

**You planned to use a smaller model at higher effort.** Add Claude Fable 5.1 at `low` to the trial. On cost per task it is frequently competitive with Claude Opus and Claude Sonnet models, and it often scores above them.

**The task depends on search or retrieval tools.** Look closely at `low`. At that level Claude Fable 5.1 calls these tools less often and may answer from memory instead.

**You want the largest improvement over Claude Fable 5.** The gains appear across levels but are biggest at the higher settings.

**The output is a long deliverable.** At `xhigh` and `max`, Claude Fable 5.1 can think for longer before it starts writing. The request can take a long time or reach `max_tokens`, so leave room for the output.

**Users watch the agent work.** Claude Fable 5.1 writes fewer user-facing updates in long tool-calling turns than Claude Fable 5 does, and the effect is stronger at higher effort and in longer tool chains. Users may see minutes of silence, or a final message about only the last step, so account for that when raising effort.